`coworkEgressAllowedHosts` is the earlier name of the Claude Desktop key `allowedEgressHosts`, which lists the hosts that the network sandbox lets shell commands reach in Code sessions. Administrators use the earlier name on a Claude apps gateway, and on Claude Desktop versions before 19.28495.0. The reason is that an earlier version of Claude Desktop ignores the newer `allowedEgressHosts` name.